Identifying high-risk student interactions required three steps once API access existed: reviewing earlier conversations, writing a judge prompt (the instructions a model follows when it decides whether to flag a message), and testing that prompt's performance. No new API integration had to come first, because one was already supporting the company's main application. Keanon O'Keefe, Senior Product Manager for AI Trust, Safety, and Quality, gave this account of how the K-12 platform MagicSchool implemented its Claude-powered safety moderation layer.